In the reference material for MCP tunnels in Claude Enterprise, Releases supplies two kinds of information: versions and digests. It differs in purpose from Migration, the topic that explains how to upgrade a release or leave research preview. An operator turns to the first to see which versions and digests are listed, and to the second for the upgrade itself.